**Git proxy flag plus higher capacity: runner won't start**

*I raised `--capacity` above one on a Claude Code self-hosted runner that uses `--use-anthropic-git-proxy`, and now it exits at launch. Why?*

Those two settings don't combine. A runner started with the Anthropic git proxy and a capacity above one fails to start with a line like this, shown without its timestamp prefix:

```text
[runner:fatal] --use-anthropic-git-proxy requires --capacity 1 (the proxy URL is per-session and linked worktrees share origin). Omit --use-anthropic-git-proxy or set --capacity 1.
```

The reason is in the message: the proxy URL is per-session, while linked worktrees share origin. You have two fixes: omit `--use-anthropic-git-proxy`, or set `--capacity 1`. Restarting without changing a flag produces the same exit. Claude Code self-hosted environments are in public beta on Team and Enterprise plans.